# Decision Guide: Directory Listing or Activity Feed in the Claude Compliance API

The Compliance API offers two views of membership. Directory endpoints list organizations and their users, and the Activity Feed records events. The right choice depends on the question.

**Which organizations does my Compliance Access Key cover?** Call `https://api.anthropic.com/v1/compliance/organizations` with the key in the `x-api-key` header and `anthropic-version: 2026-10-21`. The reply lists every covered organization in `data`, ascending by `created_at`, with `uuid`, `name`, `created_at`, and `organization_type` on each record. The `has_more` and `next_page` fields handle pagination.

**Has that set of organizations changed?** Relist on a schedule and compare the passes. Each pass has to follow `next_page` to the last page, since a partial pass would make unread organizations look absent.

**Which membership events took place?** Query the Activity Feed and look for four activity types:

- `org_deletion_requested`
- `org_deleted_via_bulk`
- `org_parent_join_proposal_created`
- `org_join_proposal_decided`

**How do I narrow activity to certain organizations?** Use the `organization_ids[]` filter, which accepts a `uuid` or the `org_`-prefixed identifier. Chat and message retrieval and the remote session list support the same filter, while the local session list has no organization filter.

**Who belongs to an organization now?** List organization users answers this, because it includes only active members. A removed user disappears from it at once.

**What did a removed user do?** Turn to the Activity Feed. The user's history stays queryable there for the full retention window, indexed by the `user_...` ID that the directory showed while the user was a member.